**Q: StockPilot workshop setup steps?**

Clone Anthropic's anthropics/cwc-workshops repository, move into the `agent-decomposition` folder, and run these commands:

```bash
git clone https://github.com/anthropics/cwc-workshops && cd cwc-workshops/agent-decomposition
uv sync
cp .env.example .env
uv run seed
uv run evals --agent before
```

After copying `.env.example` to `.env`, add your `ANTHROPIC_API_KEY` to the new file. The `uv run seed` command generates the simulated inventory data, which covers 250 SKUs. The last command runs the full baseline eval against the original StockPilot agent. It runs locally, takes about 9 minutes and needs no deploy, so the workshop suggests starting it and reading on while it runs.